`max_tokens` is checked once per Claude API request, never once per assistant turn. The difference shows up with tools. A tool loop counts as a single assistant turn however many requests it takes, and each user message that carries tool results continues that turn. Every one of those requests is limited by `max_tokens` separately, so the parameter sets no ceiling on the turn overall. The turn ends when Claude gives its full response.